**What a `renames` entry does for a user with the old name enabled**

When the `renames` map in a Claude Code `marketplace.json` sends an enabled plugin to a new name, the plugin loads under that name. `claude plugin list` and the plugin's details under `/plugin` show a notice once, such as `Renamed to "code-formatter" in the "your-marketplace" marketplace`. Claude Code rewrites the old key in `enabledPlugins` and `pluginConfigs` in the user, project, and local settings scopes. Managed settings are the exception: the plugin still loads, but Claude Code can't rewrite them, so the notice recurs until an admin updates `enabledPlugins` there.